**Q: My customer profile notes that very small companies tend to leave us. Am I right that the lead-finder skill in Anthropic's Small Business plugin marks such a company down even when it matches my other criteria?**

Yes. The lead-finder scoring guide calls a note like that a counter-pattern, and its own example is "under 10 employees churns." When the customer profile includes a counter-pattern and a company matches it, that company's fit is capped at 4 regardless of everything else.

Fit is the 0-to-10 component that measures how closely a company matches the profile, and it accounts for 40% of the lead score. A 4 sits in the 3–4 band, which the guide describes as adjacent and worth including only if signal, meaning evidence of current activity at the company, is strong.